**More tools means a more capable agent, right? I'm building a trip planner on the Claude API and keep adding to the list "just in case."**

That assumption can work against you. A tool is a function you describe to Claude with a name, a description and a JSON Schema for its inputs, and offering too many of them in a request can confuse the model. Limit the count and keep the set focused on the job at hand. For a trip planner, that might be flight search, hotel search and a weather lookup. A currency converter, a packing-list generator and a translation helper added on speculation are candidates to leave out until the planner's task calls for them.